Dropping from `high` to `low` effort partway through a conversation is refused when Claude Sonnet 5.5 runs in its thinking-off mode, `thinking: {type: "between_tools"}`. The 400 points at the message involved: `messages.N: output_config.effort 'low' differs from the 'high' in effect before it; ...`. Claude Haiku 5.5 has the matching restriction on the Claude API, returning a 400 for such a switch when its thinking is turned off. What triggers the error on both models is a per-message change of `output_config.effort` combined with thinking off.